**Anthropic Python SDK 0.100.0 and 0.109.0: Managed Agents additions**

Version 0.100.0 of the Anthropic Python SDK, released on 2026-05-06, added support for four Claude Managed Agents features: multiagents, outcomes, webhooks and vault validation. Version 0.109.0, released on 2026-06-09, added two more, namely Managed Agents deployments and environment variable credentials.